"Will my zero survive?" asks an engineer writing a seating-chart helper for a wedding planner. She has seen Go JSON encoding drop empty values before, and she is about to wrap a required number in a pointer so that the Claude API receives `0`.

With the Anthropic Go SDK, no wrapper is needed. Required primitive request fields, such as an `int64` or a `string`, and required `time.Time` fields carry the tag `api:"required"` and do not carry `omitzero`, the tag that drops zero values. Their zero value therefore goes out with the request. The illustrative `Point` type shows it:

```go
Point: anthropic.Point{
	X: 0,                // required: serialized as 0
	Y: anthropic.Int(1), // optional: serialized as 1
},
```

The rule does not extend to required maps, slices, string enums or other structs, which are left out when zero.